**Q: So `demand-draft` in the litigation-legal plugin just asked whether I want to create a matter from my letter. If I say yes, what actually changes on disk?**

A: Two things get recorded. In the Litigation Counsel plugin (`litigation-legal`) of Anthropic's claude-for-legal repository, accepting the offer from `demand-draft` puts a matter row into the matter log, `matters/_log.yaml`, marked with its origin:

```yaml
source: demand-letter
```

Alongside that, the matter's file, `matters/[matter-slug]/matter.md`, links back to the demand letter's folder under `demand-letters/`. Because of that cross-link, the drafting history stays with the letter while the matter is tracked in the portfolio.